**Q: A teammate claims Anthropic's "Reference: Custom Tool Loop" example breaks once a Claude Managed Agents session has async tools. True? We use the TypeScript one.**

It doesn't break. Both the TypeScript and the Python versions of that loop work with async tools. The gap is that neither remembers which calls it has started or answered, and in an async-tools session several idle events can name the same call, even one already under way. Whether that matters depends on your tools. If running one twice does no harm, the loop is fine as written. Otherwise add the missing record: store each call's event ID before starting it and its result before sending it, somewhere that outlives the client process.